**The `sandboxes/` directory in anthropics/anthropic-cli**

The `sandboxes/` directory of the anthropics/anthropic-cli repository contains what is needed to run self-hosted sandboxes for Claude Managed Agents (CMA) across many sessions at once, with each session isolated in its own sandbox. It has three parts: `dispatcher/`, the Go binary that assigns sessions to sandboxes; `image/`, the image that a sandbox runs; and `kubernetes/`, a Helm chart that deploys both on a Kubernetes cluster. On the cluster, every session becomes one gVisor pod, managed by the Agent Sandbox controller from kubernetes-sigs.